**Controlling Claude Desktop on managed computers**

An IT administrator may need to limit Claude Desktop sign-in to one organization, switch off desktop extensions and local MCP servers, or stop Cowork monitoring events from carrying session content. All three are handled by settings that a device management tool installs on every computer: registry values on Windows machines and a configuration profile on Macs. That bundle of settings is called a Claude Desktop policy, and deploying one is part of preparing computers for Cowork (local mode) under the HIPAA configuration for Claude Enterprise organizations.